Capturing packets to debug a slow call, a developer at a brewery sees Claude's batch-tracking requests in plain text on the internal network. She had expected them to be encrypted the whole way to the tool server.

In an MCP tunnel in Claude Enterprise, the TLS session runs from Anthropic to the brewery's proxy and ends there. The proxy decrypts each request and forwards it along a route to the MCP server. Her route uses `http://`, which leaves the hop between the proxy and the MCP server unencrypted.

If the network needs encryption past the proxy, the route should use `https://` instead. An `https://` route needs a certificate authority (CA) setting in the proxy settings, so the change has two parts: switch the route to `https://`, and add the CA setting to the proxy.